# Worked example: starting a Claude Code background session in bypassPermissions

Priya works in an isolated VM and wants a Claude Code background session that runs in `bypassPermissions`, the mode that disables most permission prompts and safety checks. A session started without the mode enabled can't enter it later, so she requests it at launch. Her options are the `permissions.defaultMode: "bypassPermissions"` setting, the `--permission-mode bypassPermissions` flag, or the equivalent `--dangerously-skip-permissions` flag.

**Attempt 1.** She runs:

```bash
claude --bg --permission-mode bypassPermissions
```

Claude Code refuses. No acceptance of the bypass warning is recorded, and a background session honors one only from user or managed settings. The remedy for this case is to accept the warning dialog in an interactive session first.

**Attempt 2.** She sets `skipDangerousModePermissionPrompt` in `.claude/settings.local.json` and nowhere else, then repeats the command. The session starts, but it ignores the bypass request and comes up in Manual mode, which asks before most edits and shell commands. Using `--dangerously-skip-permissions` would have given the same result. Had she passed `--allow-dangerously-skip-permissions`, the effect would have been that `bypassPermissions` was left out of the session's `Shift+Tab` cycle.

**Attempt 3.** She adds the key to her user settings, `~/.claude/settings.json`:

```json
{
  "skipDangerousModePermissionPrompt": true
}
```

She then starts a new background session with the original command, and the acceptance is honored.